`INVALID_JSON` is the key used in the error result that a Python manual tool loop sends Claude when a streamed tool input fails validation. The tool is skipped. The Claude API receives a `tool_result` with the call's `tool_use_id`, `is_error` set to `True`, and content that wraps the JSON-encoded bad arguments under that key.

```python
args = block.input
tool_results.append({
    "type": "tool_result",
    "tool_use_id": block.id,
    "is_error": True,
    "content": json.dumps({"INVALID_JSON": json.dumps(args)}),
})
```